**Readiness checklist before shipping Sign in with Claude with refresh tokens**

Use this list when an app will request offline access, the approval that lets it keep access to a user's Claude account through a sign-in connection.

- [ ] **The beta status is accepted.** Signing in with Claude is a Beta Service: prerelease software provided under your agreement with Anthropic, such as the Commercial Terms of Service, and the Service Specific Terms. Endpoints, parameters, and behavior can change, and it might not be suitable for production use.
- [ ] **The app really needs connections.** They come into play if you store refresh tokens, handle errors from a refresh that used to work, cut off one user's access, or answer "is your app linked to my account?" If you only need details at sign-in, the ordinary sign-in flow is enough.
- [ ] **Token storage overwrites.** A repeat sign-in with offline access keeps the connection's ID, applies the new scopes, and ends the earlier tokens. Save the newest refresh token in place of the old one.
- [ ] **Failed revocations don't log the response body.** For a Python `httpx` response from `https://auth.claude.com/v1/oauth/revoke`, report only the status and a string error code:

```python
if not response.is_success:
    try:
        error = response.json().get("error")
    except ValueError:
        error = None
    code = error if isinstance(error, str) else ""
    raise RuntimeError(f"Revoke failed: {response.status_code} {code}")
```

- [ ] **Someone can look up a link.** That person needs the Admin role in the Claude Console. They open the app at `https://platform.claude.com/customers/oauth-apps`, copy the user's Connection ID from **User events**, and look for it in **Linked customers** on **Overview**. The list holds active connections of all types, and sign-in connection rows don't name the user.